**How do I tell which employee a Claude Academy enrollment belongs to? Can I just read an email field off every record?**

Look in the `actor` object, and check its `type` first. In a response from List Academy Enrollments (`GET /v1/organizations/academy/enrollments`, a beta Claude API endpoint limited to Claude Enterprise organizations), `actor` identifies the member whose enrollment it is. A user appears like this:

```json
"actor": {
  "email_address": "user@example.com",
  "type": "user_actor",
  "user_id": "user_01WxYzAbCdEfGhJkMnPqRsTu"
}
```

When `type` is `"user_actor"`, read `email_address` and `user_id`. Reading them blindly on every record is unsafe, because other actor types can be added. Have your code branch on `type` and handle values it doesn't know separately.